The team behind a houseplant-care chatbot has a standalone Claude Console organization on the Claude API and wants its activity log in a weekly report. The organization admin plans to generate the credential today and turn the feature on next week. That sequence produces a key that cannot do the job.

The log comes from the Compliance API's Activity Feed, which a Console Admin API key (`sk-ant-admin01-...`) reads with the `read:compliance_activities` scope. The key receives that scope only if it is created while the Compliance API is on, and it never gains the scope afterward.

First, the admin turns on the **Compliance API** toggle at `platform.claude.com/data-controls/compliance`, which takes effect immediately. Next, the admin creates a new key on the Admin keys page in the Claude Console. Any key made while the toggle was off needs replacing for this purpose.